Newly promoted to executive director of a community music school, Arjun has never produced a year-end document for funders and does not know what parts it should have. He has been borrowing headings from other charities' brochures.

Claude can supply the structure along with the content. Given uploaded program data and a request for an impact report, Claude analyzes the data to find the strongest evidence of impact and produces these parts:

- **Executive Summary:** biggest achievements and key metrics, for busy executives.
- **Program Overview:** what the organization does, whom it serves and how.
- **Outcomes & Impact:** participant results in tables and charts.
- **Participant Demographics:** who was served, with context on community need.
- **Narrative Elements:** stories and quotes.
- **Financial Overview:** revenue sources and use of funds.
- **Forward-Looking Goals:** next year's objectives, grounded in this year's learnings.

Arjun should verify critical metrics against his records before distribution.